**Q: My Zoom Meeting SDK Mac app gets a 401. A coworker thinks clock differences could cause that. Can they really?**

They can. Time skew is one of the three causes that the Zoom plugin's Meeting SDK macOS 5-Minute Preflight Runbook, in the anthropics/knowledge-work-plugins repository, names for 401 or signature errors. Its fast decision tree, a short list that maps symptoms to likely causes, has this line: "401/signature errors -> backend signature claims/time skew/app credentials mismatch." Besides the clocks, then, look at the claims in the Meeting SDK signature/JWT that your backend generates, and check for a mismatch in the Meeting SDK app credentials, which are the Client ID and Secret.